**Worked Example: One Managed Agents Webhook Event, Three Attempts**

Suppose a Claude Managed Agents session finishes and emits `session.status_terminated` to a subscribed HTTPS endpoint whose server is briefly failing.

**Attempt one** fails. The platform waits before trying again, using exponential backoff with jitter that falls between 5 and 120 seconds.

**Attempt two** carries the same identity as the first. The top-level `event.id` in the body is unchanged, and the `webhook-id` header holds that same value. Because an endpoint may see an event more than once, this ID is the key for discarding duplicates.

The `webhook-timestamp` header, by contrast, is new. It is stamped afresh for each attempt, so a retry passes the five-minute freshness check applied by the SDK's verifier (`client.beta.webhooks.unwrap()` in Python). The header describes when this delivery was attempted. To log when the session actually ended, read `created_at` from the payload.

**Attempt three** is the last, since the limit is three attempts per endpoint per event. Should it succeed, the handler fetches the session and proceeds. Should it fail, the event is dropped. Nothing is queued for later and nothing tells the application about the loss. An application that has to observe every transition recovers by listing or fetching the resource.

Losing this one event does not by itself disable the endpoint. The `disabled_reason` `auto-disabled after sustained delivery failures` is set on the basis of elapsed time under continuous failure, with no attempt count involved, and the next `2xx` starts that window over.